**Q: Going from 5.5 to 5.6 is just swapping the model string, right? It's a point release.**

Don't count on that. Code written for Claude Opus 5.5 can break on Claude Opus 5.6, for example if it edits a conversation's system prompt, its tools, or earlier messages. Those same edits can break code written for Claude Sonnet 5.5 when it runs on Claude Sonnet 5.6. Sonnet has a further known case: code that turns thinking off can break, since thinking is always on in Claude Sonnet 5.6.

These are examples and may not cover everything your code does. Each new model has its own migration checklist, the Claude Opus 5.6 migration checklist and the Claude Sonnet 5.6 migration checklist. Work through the matching one before you switch to `claude-opus-5-6` or `claude-sonnet-5-6`.